**Worked example: reading sample row NCR-2026-0141**

The quality register record contract of the claude-for-manufacturing plugin (repository anthropics/claude-plugins-official) includes a sample row showing one NCR after the `ncr-writeup` skill ran and then the `root-cause-capa` skill added its 8D investigation fields. The values are sample data. An excerpt:

```yaml
record_key: Fairview_NCR-2026-0141
escape_clock: 2026-08-14T09:20:00-04:00
recurrence: first_occurrence
prior_ncr_refs: []
previous_fix_held: null
eight_d_step: "D5 drafted; D6 and D8 placeholders"
last_written_by: root-cause-capa
first_recorded_at: 2026-08-12T10:05:00-04:00
```

**The surviving clock.** Although `root-cause-capa` wrote last, `escape_clock`, the notification deadline that `ncr-writeup` took from the NCR, is still present. The contract's carry-forward rule says `root-cause-capa` never blanks the escape clock. The rule runs the other way too: re-running `ncr-writeup` on this NCR would never blank 8D fields such as `eight_d_step`.

**The first-write time.** `first_recorded_at` is a required timestamp with zone that `ncr-writeup` writes, and later writes keep the original value. Here it stays at 2026-08-12T10:05:00-04:00. Whichever row has the oldest such timestamp supplies the date in the banner.

**The null fix.** `previous_fix_held` is null because this NCR had no prior record, which leaves no fix that could have held. The contract states: "That is not the same as `true`." On the Quality Register page, a null in this field reads either *no prior fix on record* or *history not searchable*, chosen from the row's `recurrence` value. It is never read as held.